**Q: I thought XML tags were only worth it for huge documents. My Claude prompt just inserts four short values, so I can skip them, right?**

Size is not the only reason to use them. XML tags can improve a prompt's clarity even when the interpolated content, the text your template inserts, is small. One useful move is grouping related inputs into a single tagged block. A meal plan prompt might insert a height, a weight, a goal and dietary restrictions. Placing all four lines between `<athlete_information>` and `</athlete_information>` shows Claude that they belong together and describe one athlete. Large amounts of data remain one of the strongest cases for tags, and a simple prompt might not show a dramatic gain, but short inputs can still benefit.